**Q: How do I set `budget_tokens` on Claude Opus 4.7? An old tutorial says that's how you control thinking.**

You can't; the tutorial is outdated for this model. Claude Opus 4.7 and Claude Opus 4.8 support adaptive thinking only, and both `budget_tokens` and sampling parameters have been removed. Strip them from your requests and use `{type: "adaptive"}` for `thinking`.

The Models API reflects this in its entry for `claude-opus-4-8`:

```json
"thinking": {"supported": true, "types": {"enabled": {"supported": false}, "adaptive": {"supported": true}}}
```

For context, Claude Opus 4.7 is an older Opus with a 1M context window. It is highly autonomous and strong on long-horizon agentic work, knowledge work, vision and memory.